**The tool runner in the Claude SDKs**

The tool runner is a beta feature of the Claude SDKs for TypeScript, Python, Ruby, C#, Go, Java and PHP. It takes over the agent loop, the repeated cycle in which Claude requests a tool call, the developer's function runs, and the result returns to Claude. With the runner, a developer writes no `while` loop, no switch on the stop reason, and no code that pushes tool results into `messages`. In this TypeScript call, `client` is the SDK client and the two tools were defined with `betaZodTool()`:

```typescript
const runner = client.beta.messages.toolRunner({
  model: "claude-sonnet-5",
  max_tokens: 1024,
  messages,
  tools: [weatherTool, forecastTool],
});
const finalMessage = await runner;
```